The layout was settled, but the words would not come. A running coach selling a training plan kept rewriting the line at the top of his signup box, was unsure how to phrase his free first week, and had left the thank-you screen blank. The Claude marketplace lists a plugin named Popups Design & Copy - Automations.app whose description covers each of these pieces of text. It writes headlines, offers, calls to action (the prompt, often on a button, that tells a visitor what to do next), signup forms and success messages, meaning the note shown after someone submits. His opening line is the headline, the free week is the offer, and the empty thank-you screen needs a success message. The plugin starts from his website URL and brand kit.